Four kinds of request reach the C# admin service at a warehouse-automation firm, all asking that Claude in Slack be able to write to code: one public-cloud repository, a whole organization there, one repository on the company's own GitHub server, or a whole organization on it.

All four fit the write access list of a Claude Tag Bundle, `repositories` (`Repositories` in C# and Go):

- `owner/repo`: one repository on github.com
- `owner/*`: every repository that the GitHub App reaches in `owner`
- `host/owner/repo` and `host/owner/*`: the same two, on a GitHub Enterprise host

In every form, `owner` is a GitHub organization. The `host` is never `github.com`, so github.com entries carry no host prefix: `acme/api` is a valid entry. The Claude Tag API is in beta and available only to Claude Enterprise organizations.